Two people on a small infrastructure team need the list of external token issuers set up for their Anthropic organization. Mei wants to look at it once from her laptop. Daniel wants a scheduled job to pull it every night. Both ask where the credential is supposed to come from.

The Claude API's List Federation Issuers endpoint (`GET /v1/organizations/federation_issuers`) takes an OAuth access token with the `org:admin` scope, and there are two ways to obtain one. The first is a login command, which Mei can run herself:

```bash
ant auth login --scope org:admin
```

The second is a workload identity federation rule, which is the route Daniel can consider for his job. An Admin API key is not a third option, because this endpoint does not accept Admin API keys.